**Q: My team lead insists Fable 5.1 must beat Opus 5.5 on coding because it's the pricier family. Is there data either way?**

On Anthropic's SWE-bench Pro subset, the two scored the same within run-to-run noise. Claude Opus 5.5 at its default `medium` effort solved 92.8% of tasks for $0.22 USD per solved task. Claude Fable 5.1 at its default `high` effort solved 92.3% in a single run, for $1.19 USD per solved task. Opus 5.5 therefore cost about a fifth as much.

Two caveats apply. Scores on this subset can't be compared with the public SWE-bench Pro leaderboard. Both models also largely saturate the subset, so it leaves little room to separate them, and your own tasks are the better test.